Two days of keynotes, breakout sessions, and workshops in San Francisco gave developers, engineers, and founders time with the teams building Claude, according to an Anthropic recap published on May 12, 2026. That gathering was the San Francisco 2026 edition of the developer conference that Anthropic hosts every year under the name Code w/ Claude.